When a question comes up about Claude working in Slack, it helps to sort it first. It may concern cost (an organization-wide monthly ceiling, per-channel limits), memory (channel and workspace memory, which can be opened, edited and deleted), or behavior. It may concern reach (repositories, credentials, connections and plugins, grouped in access bundles scoped to different levels), who steers Claude, or location (the paired workspace and channels). These are the six decisions that a Claude Tag administrator owns.